# How to start a diligence brief with deal-team-summary

These steps cover the opening of a run of the `deal-team-summary` skill in the corporate-legal plugin, from Anthropic's anthropics/claude-for-legal repository. The skill turns M&A diligence findings into a briefing for the deal team.

**1. Ask for a brief.** The skill is meant for requests such as "brief the deal team", "what's the state of diligence", "summarize findings for [audience]" or "deal update". It also applies on the regular briefing cadence.

**2. Settle the matter.** The skill has Claude check `## Matter workspaces` in the practice-level CLAUDE.md. If `Enabled` is `✗`, which is the default for in-house users, it works from practice-level context and the matter machinery stays invisible. If workspaces are enabled and no matter is active, Claude is to ask which matter the brief is for. Answer by saying `practice-level` or by switching matters:

```
/corporate-legal:matter-workspace switch <slug>
```

With a matter active, Claude is told to load its `matter.md` for matter-specific context and overrides, and to write outputs to `~/.claude/plugins/config/claude-for-legal/corporate-legal/matters/<matter-slug>/`. Another matter's files are never read unless `Cross-matter context` is `on`.

**3. Have the context in place.** The skill draws on three inputs:

- The deal team briefing section of `~/.claude/plugins/config/claude-for-legal/corporate-legal/CLAUDE.md`, which sets cadence, format and what the business reads.
- The deal's file at `~/.claude/plugins/config/claude-for-legal/corporate-legal/deals/[code]/deal-context.md`, which names the deal lead and the timeline.
- The current findings output by the `diligence-issue-extraction` skill.